# The research card in the Chat SDK × Claude Managed Agents quickstart

The Chat SDK × Claude Managed Agents quickstart (`anthropics/claude-quickstarts`, folder `managed-agents/chat-sdk`) is a research analyst in a browser chat, built on Vercel's Chat SDK and one Managed Agents session per conversation. Its `runTurn` function ends every research turn, meaning any turn that called `web_search`, by posting a Chat SDK card. The card is written as JSX in `src/card.tsx` (`@jsxImportSource chat`). It carries a `LinkButton` pointing to the session's Console trace and a `fallbackText`.

One post has two renderings. Slack draws the JSX natively as Block Kit and Teams draws it as Adaptive Cards. The web adapter has no card renderer in v1, so it delivers `fallbackText`. The quickstart fills that fallback with a fenced ```` ```card ```` block of JSON, and `web/app.tsx` turns the fence into a styled card.

Because text written by the agent passes through the same renderer, a prompt-injected web page could lead to an imitation of the fence. The page therefore checks the JSON strictly, requiring numeric stats and a valid session ID shape, before any of it becomes a link. The quickstart's `skill.md` puts the worst case after validation at a cosmetic box linking to the Anthropic Console.

Nothing saves the card. It is not an `agent.message`, so the session's event log has no record of it. When a chat is replayed, `/api/history` rebuilds the card from each turn's `agent.tool_use` events and `processed_at` timestamps, which leaves the event log as the single source of truth.